**Q: I let ultrareview comment on a PR last week. Now I'm nervous that it will comment on every PR I review. How do I switch that off?**

You have nothing to switch off, because last week's choice didn't carry over. With ultrareview, the research preview cloud code review that Claude Code runs through `/code-review ultra`, posting findings to a pull request is decided separately for each run. The default is `--no-post`, and Claude Code never posts unless you choose to on that particular run.

A review on which you don't opt in leaves no comment on the PR. When you do want one, opt in again for that run. Posting works for pull requests on `github.com` with Claude Code v2.1.227 or later.